`.auto_pager()` in the Claude API Rust SDK (beta) makes the SDK fetch every page of a `list()` call. It goes in the spot where `.await` would normally follow `list()`, and you then loop on `try_next().await?` to work through the results. Without it, awaiting `list()` directly returns a single page.